**Q: Does every settlement offer I log with `/matter-update` in the litigation-legal plugin trip the settlement gate?**

No, only acceptance does. The `matter-update` skill in the litigation-legal plugin of anthropics/claude-for-legal applies its settlement-acceptance gate when a Strategy update means the company is accepting a settlement offer, executing a settlement agreement or authorizing acceptance in principle. Recording an offer made, an offer received or a counter does not require the gate. Where the gate does apply, the skill instructs Claude not to log the acceptance, and not to flip the matter's `materiality` log field on the basis of acceptance, without an explicit yes.